**Preventing a flood of progress messages in MCP**

A Model Context Protocol (MCP) server MAY send progress notifications at whatever frequency it deems appropriate while a long-running request is being processed. To keep those messages from flooding, specification version 2026-07-28 makes a recommendation that covers the receiving client as well as the sending server. Each of them SHOULD implement rate limiting for `notifications/progress` traffic.